`No workspace ID found` is a Claude Code error that can appear with Claude Models on Google Cloud (Anthropic managed). Fix it by setting `ANTHROPIC_GOOGLE_CLOUD_WORKSPACE_ID` to your workspace ID, which starts with `wrkspc_`, and restarting Claude Code. In `~/.claude/settings.json`, the entry belongs in the `env` block, with your own ID as the value:

```json
{
  "env": {
    "ANTHROPIC_GOOGLE_CLOUD_WORKSPACE_ID": "wrkspc_01ABCDEFGHIJKLMN"
  }
}
```

The message also mentions a `workspaceId` constructor option. Ignore it, because that option is for developers who call Anthropic's SDK from their own code.